**An unreadable `forceLoginOrgUUID` value stops sign-in**

When the Claude Desktop policy on a managed computer carries a `forceLoginOrgUUID` value that the app can't read, members can't sign in. For administrators preparing computers for Cowork (local mode) in a Claude Enterprise organization with the HIPAA configuration, the repair begins with correcting that value. The policy is then redeployed, and Claude Desktop is restarted. Members describe this failure with the words they see on screen: "Sign-in is blocked by this device's configuration".